Novelists drafting with a co-writing app talk to Claude across many chapters. The app's Go backend copes with the growing history by making an extra request every so often that asks for a recap, then splicing the recap in by hand.

Compaction, a beta feature of the Claude API, fits this job: a response can carry a compaction block that holds a summary. Turning it on in the Anthropic Go SDK takes two settings on `anthropic.BetaMessageNewParams`, the beta name and the edit.

```go
Betas: []anthropic.AnthropicBeta{"compact-2026-01-12"},
ContextManagement: anthropic.BetaContextManagementConfigParam{
    Edits: []anthropic.BetaContextManagementConfigEditUnionParam{
        {OfCompact20260112: &anthropic.BetaCompact20260112EditParam{}},
    },
},
```

An empty `BetaCompact20260112EditParam` is enough. The request is sent with `client.Beta.Messages.New`, and each response rejoins the history through `params.Messages = append(params.Messages, resp.ToParam())`. The summary can hold secrets, so the app neither displays nor logs it.